Half of a Claude API bill is not automatically available as savings, even though the batch discount is 50% (a multiplier to verify on the Pricing page). Consider a support product that answers customers live and also runs an overnight tagging job at standard tier. Customers are waiting on the live answers, so that spend is excluded. Only the overnight job counts, and half of its cost is the product's batch ceiling, the upper limit on savings from batch processing.